Two founders are about to show a prototype to a manufacturer and want a confidentiality agreement signed first. Neither has a template, and they expect to rework at least one clause once they see a first version.

The AI Lawyer plugin for Claude includes a skill named document-drafting, which drafts, revises and exports an agreement with AI Lawyer. It is intended for moments when a user asks to draft or write an agreement, contract, NDA, lease or similar document. An NDA, or non-disclosure agreement, is what the founders need.

The same skill covers the follow-up, since it also applies when a user asks to change a clause in a drafted agreement. The founders can therefore ask for the NDA, request a change to a clause, and then have the agreement exported.